**Why a session stops asking for the provider's Auto mode review**

An error status of `400`, `403`, `422`, `500`, or `502` on a request that asked for the Auto mode review can lead a Claude Desktop session to quit requesting it. The refusal comes from either the LLM gateway or its upstream provider, so look in the gateway's logs to find out which. A refusing gateway needs to accept the `safeguards` field and both `dangerous-tool-use` beta values. A refusing provider is treated like `server_unsupported`, whose fix is a provider and model that run the review. The diagnostic report shows `not_requested` with the reason `beta_rejected`.